**Two services, one Skill: can they share the same wiring?**

*One of our services calls the Messages API directly, and another is built on Managed Agents. I assumed the Agent Skills config could be copied between them.*

It can't, because each API has its own setup for Agent Skills, the packages of instructions, metadata and optional resources that Claude uses when relevant.

- **Messages API:** add an entry to `container.skills` for each Skill, giving its `type` and `skill_id`. The request must also include the code execution tool, because Skills run in that tool's container.
- **Managed Agents:** attach Skills in the agent's `skills` array, or load them from a GitHub repository mounted on the session.

Write two small pieces of configuration, one per service.